# How to Catch Missing Activity and Missing People on a Deal

Two checks in the deal cleanup checklist of `crm-autopilot`, a skill in Anthropic's small-business plugin, compare a CRM deal with recent emails and meetings to find what was never recorded. These are the steps the skill gives Claude.

**Unlogged activity**

1. Read the HubSpot deal's `notes_last_updated` field, which serves as the last activity date.
2. Look for an email thread or calendar event from the last 14 days that involves one of the deal's contacts.
3. Flag the deal if that interaction is newer than `notes_last_updated`.
4. Offer to log the missing activity, and leave the deal itself unmarked. Logging the activity updates `notes_last_updated` automatically.

**Unassociated contacts**

1. Review the people on recent emails and meetings with the deal's contacts.
2. Flag any email CC or meeting attendee whose domain matches the domain of an existing deal contact but who is not on the deal.
3. Propose adding that person to the deal. If no record for the person exists, the contact is created in the CRM first.

**The Salesforce variant for contacts**

1. Read the current associations from the `OpportunityContactRoles` subquery.
2. Create the missing person as a `Contact`, or report that the person already exists as an unconverted `Lead`.
3. Propose an `OpportunityContactRole` only after that step.
4. Announce both the `Contact` and the role before writing either one.

Every proposal from these steps goes into a review list, and only the approved ones are written.